**Max gift for a Claude Pro subscriber**

A Max gift, which is a Claude gift subscription for the Max plan, upgrades a web Pro subscriber to Max for the gift duration. Once the gift ends, the Pro subscription resumes. Any unused time from the Pro billing cycle is added as account credit. These rules cover people who subscribe to Pro on the web; an active iOS App Store or Google Play Store subscription must end before a gift can be redeemed.